**Q: My manager wants a yes or no: does moving to the latest Claude model save money?**

The honest reply is "often, but test it." Across the upgrades Anthropic measured, a newer Claude model cost up to 40% less on typical workloads and up to 87% less per solved task on a coding benchmark. Two of the upgrades, however, cost more in some tests.

Quality has a similar exception. No upgrade lost ground on the SWE-bench Pro or Terminal-Bench 3 benchmarks, and most gained, but Claude Fable 5.2 scored lower on one research benchmark.

To give your manager a firm answer, run both models on tasks from your own traffic and compare cost per completed task instead of price per token.